**Organization tunnel endpoints (Claude API)**

List Tunnels, Get Tunnel, Archive Tunnel, Reveal Tunnel Token and Rotate Tunnel Token are five operations among the beta Organization endpoints of the Claude API. The first two are `GET` requests, and the other three are `POST` actions on a single tunnel identified by `tunnel_id`. Anthropic's API reference marks every one of the five as Deprecated.

```
GET  /v1/organizations/tunnels
GET  /v1/organizations/tunnels/{tunnel_id}
POST /v1/organizations/tunnels/{tunnel_id}/archive
POST /v1/organizations/tunnels/{tunnel_id}/reveal_token
POST /v1/organizations/tunnels/{tunnel_id}/rotate_token
```